Does the choice of cloud decide whether handling for declined Claude requests is listed as stable? Google Cloud customers see a stable status under both the Google managed and Anthropic managed Claude Models offerings. So do users of Microsoft Foundry, Claude Platform on AWS, Amazon Bedrock with its bedrock-runtime entry, and the Claude API itself. The status belongs to refusals and fallback as a whole, while client-side fallback and server-side fallback are each beta.